Two tiers of a personal-budgeting chat app broke on the same afternoon. The free tier uses Claude Haiku 5.5 with thinking set to `disabled`, and the paid tier uses Claude Sonnet 5.5 with thinking set to `between_tools`. Both began returning 400 errors once the developer added a mid-chat setting to make the model work harder on debt-payoff plans.

That setting is per-message `effort`, placed in a system message's `output_config` under beta `mid-conversation-output-config-2026-07-01`. On these two models it works only with thinking on:

| Model | Thinking value that returns a 400 with per-message `effort` |
|---|---|
| Claude Sonnet 5.5 | `between_tools` |
| Claude Haiku 5.5 | `disabled` |

The developer either turns thinking on for conversations that use per-message `effort`, or keeps the current thinking value and leaves per-message `effort` out of those requests.